Two limits affect anyone who wants no data retained on Claude Models on Google Cloud (Anthropic managed). The first concerns organizations: an agreement in place for another Anthropic organization doesn't carry over to this one. The second concerns models: Claude Opus 5.6 and the other Covered Models need data kept for 30 days unless the organization qualifies for an exception. The arrangement itself is called zero data retention (ZDR), and the person to contact for it is your Anthropic account representative.